**Commit signing can't reach my key agent from the sandbox, so I was going to put `git commit` in `sandbox.excludedCommands`. Seems harmless for one command. Any catch in Claude Desktop Code sessions on Claude for Government?**

There is one. Git runs other files during a commit, such as hook scripts kept in the working tree, and a sandboxed command can change those files. A `git commit` exempted through `sandbox.excludedCommands` then runs that code outside the sandbox. On macOS, an alternative keeps the commit sandboxed: list the agent's socket path under `sandbox.network.allowUnixSockets` in your Claude Code settings file. That route has its own trade-off, since all your sandboxed commands can then ask the agent to sign or authenticate.